# Building the token exchange block for self-hosted Claude Managed Agents, one requirement at a time

Under `inference.provider: gateway` and `inference.credentials.supplier: oauth_exchange`, a self-hosted Claude Managed Agents server can trade a signed assertion for a token at an OAuth token endpoint. The optional `inference.credentials.exchange` group describes that request. Start small, and add only what the endpoint asks for.

**Step 1: the two required keys.** Any exchange needs `token_url` and `grant_type`.

**Step 2: request shape.** `scope` is optional and lists scopes separated by spaces. `encoding` is `form` unless you set `multipart`.

**Step 3: a client secret.** Set `auth.type` to `client_secret_basic` or `client_secret_post`. Either type requires `auth.secret_file`, the path of the file that holds the secret, and `exchange.auth` in turn requires `client_id`.

**Step 4: trusted authorities.** `exchange.ca_file` is the path of a PEM file of certificate authorities that the server trusts for the token endpoint. It is optional and has no default. The callback that supplies the assertion has a separate optional setting, `inference.credentials.assertion.auth.ca_file`.

**Step 5: extras.** `params` holds up to 16 additional request parameters, and `headers` adds request headers for the token endpoint. Both are file only, with no environment variable, like `inference.gateway.model_map`. Quote every value in `headers` and `model_map`, as for `inference.headers`.

The finished group, shown without the required `assertion` settings:

```yaml
inference:
  credentials:
    supplier: oauth_exchange
    exchange:
      token_url: https://idp.example.com/oauth/token
      grant_type: urn:ietf:params:oauth:grant-type:jwt-bearer
      scope: models.read models.invoke
      client_id: cma-server-client
      auth:
        type: client_secret_post
        secret_file: /run/secrets/exchange-secret
      ca_file: /etc/ssl/idp-ca.pem
      headers:
        X-Tenant: "0042"
```